A working `curl` command is all that a laundromat chain's developer has from the identity team. It posts to a token address with a grant type, two scopes, an extra field, a custom header, and a multipart body. The machine-servicing agents need their server to send the same request. With `inference.credentials.supplier: oauth_exchange`, a self-hosted Claude Managed Agents server builds it from the settings under `inference.credentials.exchange`.

An exchange requires `token_url` and `grant_type`. The rest are optional. `scope` takes scopes separated by spaces, and `encoding` is `form` unless set to `multipart`. `params` (at most 16 extra parameters) and `headers` (quote every value) are maps that exist only in the settings file.

```yaml
inference:
  credentials:
    exchange:
      token_url: "https://login.example.com/oauth/token"
      grant_type: "urn:ietf:params:oauth:grant-type:jwt-bearer"
      scope: "models.call models.read"
      encoding: multipart
      params:
        site_group: "north"
      headers:
        X-Caller-Version: "2"
```